Gather the inputs, draft the memo structure, then set the output format: that three-step sequence is how a private equity investment committee memo gets produced under one skill in the anthropics/financial-services GitHub repository from Anthropic. The steps are numbered Step 1, Step 2 and Step 3 in that order, and they make up the workflow of the ic-memo skill in the valuation-reviewer agent plugin.